**Review comments: SEP references in an MCP client's README**

The change under review lists the Specification Enhancement Proposals (SEPs), the numbered change proposals of the Model Context Protocol (MCP), that the client's authors consulted:

```text
Auth:        SEP-985, SEP-990, SEP-1036
Elicitation: SEP-1034
Errors:      SEP-1330
```

Every proposal named in these comments is Standards Track with the status Final (finalized, reference implementation complete). Dates are creation dates.

**Line 1.** SEP-985 (2025-07-16, OAuth 2.0 Protected Resource Metadata aligned with RFC 9728) and SEP-990 (2025-06-04, enterprise identity provider policy controls during MCP OAuth flows) belong here. SEP-1036 looks like a slip for SEP-1046 (2025-07-23), the OAuth client credentials flow. Three authorization proposals are absent: SEP-991 (2025-07-07, URL-based client registration using OAuth Client ID Metadata Documents), SEP-2207 (2026-02-04, OIDC-flavored refresh token guidance) and SEP-2468 (2026-03-25, recommending the issuer `iss` parameter in auth responses).

**Line 2.** SEP-1034 (2025-07-22, default values for all primitive types in elicitation schemas) is correct. Move SEP-1036 (2025-07-22, URL mode elicitation for secure out-of-band interactions) and SEP-1330 (2025-08-11, elicitation enum schema improvements and standards compliance) here.

**Line 3.** The intended number is probably SEP-1303 (2025-08-05), input validation errors as tool execution errors. Add SEP-2164 (2026-01-28), which standardizes the resource-not-found error code.

**Missing line.** Transport and tracing need SEP-1699 (2025-10-22, SSE polling via server-side disconnect), SEP-2243 (2026-02-04, HTTP header standardization for the Streamable HTTP transport) and SEP-414 (2025-04-25, OpenTelemetry trace context propagation conventions).